The time between a vulnerability being discovered and being exploited is shrinking because of AI, in Anthropic's view. Current models already find software flaws very effectively, it argued, and it expects the next generation to be especially good at exploiting them autonomously. From this Anthropic concluded that defenders need frontier capabilities, delivered both by Claude itself and by partners. That reasoning accompanied the public beta launch of Claude Security.